**Exercise with solution: cost per solved task at the low-price end**

*Problem.* Four single-model configurations from Anthropic's internal agentic-coding benchmark (370 repository tasks graded by their own tests) appear below. Effort is the Claude Platform setting that exchanges cost for intelligence. Divide cost per attempt by solve rate to approximate the cost per solved task, then interpret the result.

```python
runs = {
    "Claude Sonnet 5.5, medium": (0.16, 0.627),
    "Claude Sonnet 5.5, high":   (0.33, 0.778),
    "Claude Opus 5.5, low":      (0.35, 0.748),
    "Claude Opus 5.5, medium":   (0.84, 0.866),
}
for name, (usd, rate) in runs.items():
    print(name, round(usd / rate, 2))
```

*Solution.* The Python script prints 0.26, 0.42, 0.47, and 0.97 USD. These are derived figures, and three observations go with them.

First, the two middle rows are priced within two cents per attempt. Claude Sonnet 5.5 at `high`, its default, came out 3 points ahead of Claude Opus 5.5 at `low` and slightly cheaper. Each was measured with one attempt per task and 369 of 370 tasks scored, so the margin rests on single runs.

Second, the cheapest row leaves the most work undone. Dropping Claude Sonnet 5.5 to `medium` brought the cost to about 48% of its default level and took roughly 15 points off the score, again on one attempt per task.

Third, the second and fourth rows are the default-to-default comparison without an advisor model. Claude Sonnet 5.5 trails Claude Opus 5.5 by about 9 points while costing about two fifths as much per attempt.

The division ignores what an unsolved task costs afterward, such as an engineer's time, so add that amount for your own workload before ranking the rows.